A request in a Claude API Message Batch can succeed and yield a Message, fail and yield an error response, or never be attempted, for reasons such as cancellation or expiration. Whichever happens, the outcome is reported in the `result` field, whose type is `BetaMessageBatchResult`. Next to it sits the `custom_id` string, which says which request the outcome belongs to. These two fields make up one line of the results file, the object named `BetaMessageBatchIndividualResponse`.

```json
{"custom_id": "request-2", "result": {"type": "canceled"}}
```